# How to Update an Existing `cma-mcp` Setup

These steps are for anyone who set up the old Managed Agents MCP server from `managed_agents/cma-mcp` in anthropics/claude-cookbooks and wants to use the version in anthropics/claude-quickstarts. The server works with Claude Managed Agents, Anthropic's hosted runtime for stateful, tool-using agents. Its nine tools and its two transports, the stdio server and the HTTP server, behave as they did before, so the work lies in the setup.

1. **Get the code from its new location.** It is at `claude-quickstarts/managed-agents/mcp-server-typescript`.

2. **Check how you registered the stdio server.** The directory is now named `mcp-server-typescript` instead of `cma-mcp`. If your registration used an absolute path, register the server again from the new location.

3. **Rename the bearer token variable.**

   ```
   old: CMA_MCP_TOKEN
   new: MANAGED_AGENTS_MCP_TOKEN
   ```

4. **Count the characters in the token.** It has to be at least 32 characters long. With anything shorter, the HTTP server refuses to start.

5. **Create the environment the new way.** An environment is the sandbox that is defined for a Managed Agent's sessions. In the new version it is defined in `environment.yaml` and created with the `ant` CLI. The inline `--config` command from the old version is gone.

These steps cover three of the five changes made in the move. The remaining two are the HTTP server's new default bind address and the new `ALLOWED_AGENT_IDS` variable.